**`terminal prompts disabled` on a host other than GitHub**

During a Claude Code watch (Claude's ongoing pull request work after `/ship` or `/steward`), this message means git couldn't ask for a sign-in. Outside GitHub, use a second terminal in your checkout:

1. Run `git config credential.helper`.
2. If it prints nothing or `cache`, follow `git help credentials` to set up a helper that keeps your sign-in. Git's `store` helper saves it unencrypted on disk.
3. Run `git push --dry-run --no-verify origin HEAD` and sign in.

Setting up a helper ends the watch. Type `/steward` to restart it, repeating any `+botname` or base branch that you named.